**I'm pretty new to this, so sorry if it's basic. If I want Claude to pull earnings material or a company's integrated report through Speeda, are there specific tools for that?**

There are three. The Speeda connector, listed in Claude's marketplace, includes `get_financial_results_briefing_long_summary`, `get_flash_earnings_report_content` and `get_integrated_report_long_summary` for earnings and disclosure content. Going by their names, the first returns a long summary of a financial results briefing, the second returns the content of a flash earnings report, and the third returns a long summary of an integrated report. These tools fit with the primary disclosures that Speeda's listing says the connector can access, such as securities reports and timely disclosures.